A developer tuning a podcast show-notes generator has to present progress on Friday and wants a score chart. Her eval results page has only a summary table and per-case rows, so she considers overwriting it with a custom dashboard.

That page comes from the lite builder, `build-report-lite.mjs`, in the claude-api skill's eval hill-climbing workflow (`/claude-api hillclimb`), which improves a Claude app through repeated runs of a fixed eval. When someone asks for more than the report shows, the workflow builds the additional view as an extra page beside `report.html`, never in place of it. With the lite report, such a request could be a chart, the diff displayed on the page, or a dashboard. The skill's report schema has guidance for pages beyond `report.html`. Her chart therefore becomes its own page, and the generated report stays intact.